Support for the `output-300k-2026-03-24` beta header extends beyond Claude Opus 5.5. On the Message Batches API, the header permits up to 300k output tokens on eight other models. From the Opus family, these are Claude Opus 5, Claude Opus 4.8, Claude Opus 4.7 and Claude Opus 4.6. From the Sonnet family, they are Claude Sonnet 5.5, Claude Sonnet 5 and Claude Sonnet 4.6. Claude Haiku 5.5 is the one Haiku model on the list.